A tooling developer wrote a wrapper that launches Claude Code on the company's own machines and supplies its own instructions as text. He expected those instructions to stand alone, but sessions behave as though the server's instructions are present as well.

They are. The Claude Code 2.1.345 notes (December 10, 2026) listed a breaking self-hosted runner change made in 2.1.283: a wrapper's `--system-prompt` or `--append-system-prompt` text adds to the server's prompt. Passing text to either flag therefore does not replace what the server sends. To replace the server's prompt, the wrapper must use the flag's `-file` form. The developer should put his instructions in a file and switch the wrapper to that form. A wrapper that only means to add instructions can keep passing text.